**How long can an async tool call run before message threads become a problem? Our data pipeline takes a while.**

Minutes are enough to cause trouble. Message threads in the Claude Messages API are short-lived, so an async call that runs for minutes can outlive its thread. When you then send the late result (the output that you deliver after the call first reported as running), the request returns a 404 error. Occasional cases can be handled by replaying the conversation in a new create request. If most of your late results would arrive after the thread is gone, send the conversation without `thread`. Do the same whenever a call is still running at a `compaction` block.